Looking for token usage or the reason a reply ended among the text fragments of a Claude stream is a search in the wrong event. The Claude Messages API separates new content from message-level updates, in the TypeScript SDK as well as over raw HTTP. Incremental pieces of content, the part that gets printed as Claude writes, arrive in `content_block_delta`. The `stop_reason` and the usage information arrive in `message_delta`.